# Questions and answers: where Claude Code artifacts work

An artifact is a live web page that Claude Code publishes from a session to a private URL on claude.ai.

**Which surfaces can publish one?**
The Claude Code CLI, the VS Code extension, cloud sessions, and the Claude desktop app at version 1.13576.0 or later.

**Can Claude Tag publish artifacts?**
Yes, when the organization has both Claude Tag and artifacts enabled. These sessions need no sign-in step.

**What about `claude remote-control`?**
A session served by `claude remote-control` can publish if you started that session yourself. This requires Claude Code v2.1.281 or later.

**My script runs Claude Code with `-p` and produces no artifact. Why?**
Artifacts are off by default when you use the `-p` flag from your own terminal or scripts. They are also off by default in the Agent SDK, in the GitHub Action, in MCP-server contexts, and whenever `CLAUDE_CODE_DISABLE_NONESSENTIAL_TRAFFIC` is set.

**I use an Anthropic API key. Is that enough?**
No. Sessions that authenticate with an API key, a gateway token, or a cloud-provider credential cannot publish. The session needs a claude.ai account behind it, which you connect by running `/login` in the CLI or desktop app.

**Do artifacts work when Claude Code runs through a cloud provider?**
They don't. The model provider must be the Anthropic API, which leaves out Microsoft Foundry, Amazon Bedrock, and Google Cloud's Agent Platform.